**Scenario: keeping track of two Compose directories, then backing out**

Priya upgraded a self-hosted Claude Managed Agents stack on Docker Compose and now wants to restore a database backup. She has two Compose directories, one for the old release and one for the new, and each command belongs in a particular one.

Her stack uses an extra Compose file and a custom project name, so she exports both in the terminal that she'll use throughout. `COMPOSE_FILE` has to list every file, `docker-compose.yml` included. If she had a `docker-compose.override.yml`, it would be listed too.

```bash
export COMPOSE_FILE=docker-compose.yml:docker-compose.egress.yml
export COMPOSE_PROJECT_NAME=<project-name>
unset ANTHROPIC_BASE_URL ANTHROPIC_API_KEY ANTHROPIC_AUTH_TOKEN
unset CMA_SANDBOX_WORKSPACE_KEEP
```

The first `unset` keeps Compose from passing those values to her server for model calls. The second matters because a value for `CMA_SANDBOX_WORKSPACE_KEEP` in her terminal could switch idle cleanup back on.

Her goal now is to have only the database running. `docker compose down` is run wherever the stack was last started. Priya last started it in the new directory, so she runs it there. After a failed redeploy, the right place would have been the old directory. She then moves to the old directory, where the rest of the restore takes place, and starts the database alone:

```bash
docker compose up -d --wait postgres
```

She loads the backup into a second database. At this point, her team decides to stay on the new release after all. The databases haven't been swapped, meaning that the restored one hasn't taken the current one's name, so returning is still possible. She runs `docker compose down` in the old directory and then `docker compose up --build -d` in the new one.